# Troubleshooting: a self-hosted Claude Managed Agents upgrade to 0.20.0 fails on Kubernetes

These entries cover Kubernetes deployments of self-hosted Claude Managed Agents that are moving from 0.15.0 or an older release. The server values file is `cma-server-values.yaml`, and each sandbox values file has a name such as `cma-values.yaml`.

## `helm upgrade` fails

**The server values file has no `earlierNames`.** Coming from 0.15.0 or earlier, the setting is mandatory. Look at the name of your server's Deployment: `cma-onprem` calls for `true`, and `cma-server` calls for `false`. Don't remove it afterward, because later upgrades need it too. With `true`, your commands use the earlier object names.

**The deployment uses `egress.mode: gateway`.** From 0.15.0 or earlier, this mode needs your server's Services named in the sandbox values file. Add them and run the upgrade again.

**A sandbox values file has no `egress.mode`.** This affects upgrades from 0.14.0 or earlier, and every sandbox values file must set it. The old default corresponds to `publicInternet`, set together with `egress.clusterCIDRs` and `egress.cmaServer`.

## The new server doesn't start

**An attribution setting is left over.** Delete `inference.attribution` or `CMA_INFERENCE__ATTRIBUTION`, since releases after 0.15.0 refuse to start with either one. Session, agent, and environment IDs go along with every model call to the Claude API.

**No encryption key is configured.** From 0.14.0 or earlier, set `CMA_STORE__CREDENTIALS_ENCRYPTION_KEY`, which is one of the database settings.

## The server runs, but stored credentials don't work

A deployment on 0.14.0 or earlier that had no encryption key needs one more step once the upgrade is done:

```bash
cma-server reseal
```

Until that command runs, the stored credentials remain unusable.